The financial services plugins for Cowork are starting points that a firm can adapt. They consist of file-based Markdown and JSON, so customizing them takes no code or infrastructure, only direct edits to the plugin files. A firm can add its terminology, processes, and formatting standards to skill files. It can swap or add MCP (Model Context Protocol) connectors to point at its specific data providers, and it can adjust workflow instructions to reflect how its team does analysis.